# How to change your commercial-legal practice profile

The commercial-legal plugin in Anthropic's claude-for-legal repository keeps what it learned about your contracts team in a practice profile, a plain text file written by its `cold-start-interview` skill:

```
~/.claude/plugins/config/claude-for-legal/commercial-legal/CLAUDE.md
```

**For a quick change, edit the file.** A new fallback position, a revised threshold or a name swap needs nothing more. The skill instructs Claude to write the profile as prose with occasional tables and to avoid YAML, on the grounds that people edit it "in a text editor, not a schema validator."

**For larger changes, run a command.**

```
/commercial-legal:cold-start-interview --redo
/commercial-legal:cold-start-interview --redo <section>
/commercial-legal:cold-start-interview --check-integrations
```

The first repeats the full interview. The second re-interviews you on one part only. The third re-checks which integrations are connected.

**Know where to look first.** The skill names three areas as the ones most often adjusted after first setup:

1. The escalation thresholds and approval matrix, which set who can approve what and where a matter goes next.
2. The playbook positions on limitation of liability (LoL), indemnity and DPA (the data protection terms).
3. The "one thing" deal-breaker, the term the team named as the one that stops a deal.

**Remember where the positions came from.** They draw on two inputs: your interview answers and the seed documents, which are recent signed agreements you supply. The skill tells Claude not to skip the seed documents, because the interview captures what a team thinks its playbook is and the signed agreements show what it actually is. It treats both as mattering.